**So when Anthropic says "agentic AI" in its Cowork webinar, that just means a chatbot giving smarter answers, right?**

No, Anthropic draws the line elsewhere. The on-demand webinar "The Future of AI at Work: Introducing Cowork" explains what agentic AI looks like as "The difference between asking questions and getting work done." Its picture of the future of AI at work is one in which Claude "doesn't just answer questions, but actually does the work alongside you." In that framing, the distinction is about Claude carrying out tasks with the user, not about answer quality. The presenters, Anthropic's Boris Cherny and Mikaela Grace, set out to show what the term "agentic AI" means in practice.